**Is searching `with_raw_response` enough to cover raw responses?**

*I found our four uses of it while preparing for `anthropic` Python SDK 1.x and figured that area was fully mapped.*

You have one of three searches done. `with_raw_response` locates the raw-response call sites, but code can also refer to the `LegacyAPIResponse` class, which 1.x removes, in files that never make the call. Type annotations and imports are where it turns up, and two more strings find them: `LegacyAPIResponse` and `_legacy_response`.

```bash
rg -n -F 'with_raw_response' src/
rg -n -F 'LegacyAPIResponse' src/
rg -n -F '_legacy_response' src/
```

Running `pyright` or `mypy` once 1.x is installed is a good cross-check, since a type checker flags nearly all of the edits that the 0.x to 1.x upgrade requires.